An engineering lead keeps getting the same question from new developers on her Zoom chat integration: which settings do they fill in, and which matter only for the bot?

The Zoom plugin's team-chat setup guide (anthropics/knowledge-work-plugins) recommends a `.env.example` template in the project root that sorts the variables into three groups:

```bash
# Zoom App Credentials (Required for both APIs)
ZOOM_CLIENT_ID=
ZOOM_CLIENT_SECRET=
ZOOM_REDIRECT_URI=http://YOUR_DEV_HOST:4000/auth/callback

# Chatbot Credentials (Required for Chatbot API only)
ZOOM_BOT_JID=
ZOOM_VERIFICATION_TOKEN=
ZOOM_ACCOUNT_ID=

# Server Configuration
PORT=4000
```

"Both APIs" means the user-level Team Chat API and the bot-level Chatbot API. Someone working only on user messaging fills in the first group, and someone building the chatbot fills in the second group as well. `PORT=4000` is server configuration.